A brewery-tour booking company has a script that calls Claude Platform over plain HTTP to copy its throttle settings into a spreadsheet. It asks for ten rows, and some groups never reach the sheet.

The script is reading only the first page from the Rate Limits API, which is part of the Admin API. Both list endpoints, organization and workspace, page the same way, and there are two fixes.

The simpler one is to drop the optional `limit` query parameter. The response then holds every remaining entry, and `next_page` is `null`.

The other keeps `limit`, which accepts 1 to 1,000. When `limit` cuts the list short, `next_page` carries a cursor. The script sends that cursor back as the `page` query parameter, repeats the same filters (such as `group_type`), and loops on `next_page` until it has collected every entry.